A time limit line in the system prompt shortens how long a Claude Managed Agents (beta) dynamic workflow run may live. Without one, the run's lifetime defaults to 24 hours; the agent is able to set a shorter lifetime when asked:

```text
Give the run a one-hour time limit.
```

Choose a value a few times longer than the work should take, and keep it under 24 hours. The request is made in the prompt because the agent, not client code, writes the workflow and starts the run.